**Q: We're porting a research agent to Messages API message threads. The old version shrank its history by overwriting early turns with a recap. How does that step translate?**

It becomes a new thread. A message thread (beta, header `message-threads-2026-08-12` on every request) is a conversation the API keeps on the server for a short time, and it is append-only, so a recap can't take the place of turns it already holds. Have your own code write the recap, then send it as an ordinary message in a fresh create request. Include `system` and `tools` again, as on any first request of a thread.

```json
{
  "system": "<same system prompt>",
  "tools": ["<same tool definitions>"],
  "messages": [{"role": "user", "content": "<recap from your code>"}],
  "thread": {"type": "create"}
}
```

Later turns continue from the `id` of the new response.